Volunteers at a community food pantry want AI help with shift schedules and supply lists. So far the coordinator has used her personal assistant tool, which has whatever credentials she has. The volunteers would rather agree as a group on which resources and tools the helper works with.

A multiplayer agent makes that group decision possible. In the Claude Academy course Building Effective Human-Agent Teams, a multiplayer agent is one that operates as itself instead of as an extension of one user. Because it has its own identity, the team can decide together what it has access to and what tools it can use.

For the pantry, that means holding the conversation as a team and settling two lists: what the agent should be able to access, and which tools it should be able to use.